`AWSCredentials` is a field of `aws.ClientConfig` that the Anthropic Go SDK added in version 2.23.0, released on 2026-12-16. It lets the client sign requests with AWS credentials that the program has loaded beforehand. The same release also introduced two caller types for Amazon Bedrock, one for IAM users and one for the root user.